The Function integration, which appears in Claude as the "Function Health" connector, lets Function members view lab results, ask health questions, and get nutrition plans. Chats in Claude that use this integration are not used to train Anthropic's models. A conversation in which a member has Claude summarize Function lab results through the connector is one such chat.